**Eight Stages and Six Steps: Two Views of the Zoom Plugin's macOS Video SDK Lifecycle**

The Zoom plugin for Claude describes the lifecycle of a macOS Zoom Video SDK app twice on its "macOS Lifecycle Workflow" page: once as an eight-stage flowchart and once as a six-step operational sequence. Both follow the same order, and the table pairs them.

| Flowchart stage(s) | Operational step |
|---|---|
| Fetch token | Request token from backend. |
| Initialize SDK; Attach delegates | Initialize SDK and delegate/event bridge. |
| Join session | Join session with user identity. |
| Start camera/mic/share | Start media after join confirmation. |
| Process participant and media events | Handle remote participant/media updates and view lifecycle. |
| Leave session; Cleanup windows and SDK resources | Stop media and release resources on leave. |

The counts differ because two operational steps each cover a pair of flowchart stages. Initializing the SDK and attaching delegates, which together give the app its bridge for SDK events, are one step in the list, and in both views they come before the join. Leaving and cleaning up are likewise merged.

Each view supplies details that the other omits. The operational sequence says that the app joins with a user identity, that in-session work includes the view lifecycle as well as updates about remote participants and media, and that media is stopped on leave. The flowchart names what gets cleaned up at the end, which is the app's windows and the SDK's resources.